Consider a support triage agent in Claude Managed Agents that acts on instructions hidden inside a ticket, so that risk detection flags it for a high-risk session. The administrator reads the finding and looks for a change that prevents a repeat. In this example, the remedy concerns the agent's tools: those that the agent has no need for get turned off.